"video sdk ios", "zoom video ios", "ios custom video", "xcframework video sdk" and "ios video session" are five trigger phrases declared in the Zoom plugin for Claude, which sits among the partner-built plugins in Anthropic's `knowledge-work-plugins` GitHub repository. All five belong to a single skill about the Zoom Video SDK for native iOS apps. Alongside those triggers, its front matter carries this setting:

```yaml
user-invocable: false
```

The skill in question is named `zoom-video-sdk-ios`.